No refresh token is kept by Claude Desktop on 3P after a brokered Microsoft Entra sign-in, unless that sign-in fell back to the browser through the `browserFallback` setting. What the app saves is a reference to the account that signed in. Custody of the credential, and its silent renewal using the device's primary refresh token, belong to the OS identity broker, the Microsoft sign-in component of the operating system.